**What an admin should recheck when moving Claude Science into Claude**

Plugins, connectors, network access, and memory are the areas an admin should look over while setting up Claude Science in Claude. The review is needed because little of the earlier configuration follows the organization: anything set for custom connectors, for Modal, or for NVIDIA BioNeMo NIM stays behind. A few items do transfer, but most organization settings from the standalone Claude Science app have no automatic carry-over.